Fifteen minutes, down from multiple weeks, is the time Anthropic's Claude Enterprise case study gives for a vendor security risk assessment at the healthcare company League. The security team there also saw its response times drop from 3+ weeks to a few hours. A human provided sign-off after Claude's validation, and 49 of the last 53 assessments were validated as safe in this way. The assessments are carried out by a Claude skill.